**My approval script works for most connectors, but some come back 400 with `connector_requires_setup`, `connector_previously_removed` or `legal_attestation_required`. What do those mean?**

All three mean that Approve Connector Request, in the beta Connectors API for Claude Enterprise, can't enable the connector while your organization has no Connector for that directory listing.

- `connector_requires_setup`: the connector needs input at enable time that only claude.ai's settings can take. `details.setup` says which input.
- `connector_previously_removed`: the organization enabled this connector earlier and has since removed it.
- `legal_attestation_required`: the organization must accept legal terms each time it enables a connector, so this applies to any connector.

The remedy is the same in each case. An owner can enable the connector in claude.ai, and doing so approves the Connector Request, so have your script route these to an owner.